**This is my first time hiring anyone. When the Small Business plugin asks for responsibilities, must-haves and nice-to-haves, what is it actually after?**

Those are three separate fields in the role intake of the job-post-builder skill, which belongs to Anthropic's Small Business plugin. Key responsibilities means three to five things the new hire will own day to day. Must-have qualifications are hard requirements, such as years of experience, specific skills and credentials. Nice-to-have qualifications are the ones you prefer but do not require. If you haven't supplied one of these, Claude is told to ask you rather than guess, since a wrong assumption about credentials costs more than a question.